**Claude Desktop migration does not repeat for a second organization**

Migration into an Enterprise Admin Console organization, the step that copies a user's earlier Claude Desktop work so it appears under the organization, doesn't run again on a device that already migrated into another admin console organization. A typical case is a device that first joined a test organization. For such a device, the administrator can let its user import earlier sessions instead.